Organizational Agent Skills are folders of instructions, scripts and resources that carry a company's own practice into Claude API requests. An organization can use them to apply brand formatting to documents, to structure notes and reports around company templates, and to run analytical procedures specific to the business. A Skill is named in the `container` parameter of a Messages API request and needs the code execution tool. Custom Skills are shared across a workspace: any API key with access to that workspace can read, use and delete them.